A pull request for a trivia night question writer deletes the screen that says "we couldn't answer that," reasoning that another model now catches every decline. The reviewer should ask for the screen back.

Setting `fallbacks` turns on server-side fallback, the Claude API beta (header `server-side-fallback-2026-07-01`) that retries a refused request on another model, but a retry isn't guaranteed. The API returns the refusal, with no later entry run, when the refusal's category is excluded, when default routing has no model for the category, when a tool-use block is open in a stream, or when a compaction summary was declined. In those four cases `stop_details.recommended_model` is `null`. On a message thread, the API might also skip a fallback model. Rate limits and requests with a schema add further cases, so the app still needs a path that shows a refusal.